**Q: Someone just promised me a report by Friday and I want it recorded. Which Unpaid Intern command fits, and what gets saved?**

Use /capture. In the Unpaid Intern plugin on the Claude marketplace, /capture logs one commitment with four details: its owner, its date, the deliverable and the source. In your case, the owner is the person who made the promise, the date is Friday, the deliverable is the report, and the source is where the promise came from. The command is described as logging a single commitment. If you have a whole transcript or set of notes to work through, the plugin's /debrief command turns those into decisions, follow-ups, a meeting row and sources.